Tool use with Claude follows a specific back-and-forth pattern between the application and Claude, made up of four steps. The first is the initial request, sent by the application. The second is the tool request, made by Claude. Data retrieval, the third, is carried out by the developer's server. The fourth is the final response, which Claude generates after the application sends back the retrieved data.